**Q: Our services are scattered across several Opus versions. Before I roll out schema-constrained responses everywhere, which ones actually qualify?**

Seven Opus models support structured outputs, the stable Claude Platform feature that makes Claude's response follow a JSON schema included in the request. Check your services against these IDs.

From the 4 series:

- `claude-opus-4-5-20251101`
- `claude-opus-4-6`
- `claude-opus-4-7`
- `claude-opus-4-8`

From the 5 series:

- `claude-opus-5`
- `claude-opus-5-5`
- `claude-opus-5-6`

Only the Opus 4.5 entry uses a dated ID, so copy its `20251101` suffix exactly. A service on any of these seven can send a schema. With the Anthropic Python SDK, that means calling `client.messages.parse` with a Pydantic class as `output_format` and reading `parsed_output` from the response.